Copying a secret into every terminal has become tiresome for the developer of a crossword-clue checker. He would rather log in the way he does on a website and let his scripts pick it up.

Signing in with `ant`, the Claude Platform CLI, does that, and it is the recommended method for local development:

```bash
ant auth login
```

His browser opens for the sign-in. From then on, both the Claude SDK and the `ant` CLI use the resulting credentials automatically.

One exception applies to his setup. The automatic use holds unless `ANTHROPIC_API_KEY` is set in the environment. If the terminal where he runs the clue checker still has that variable from his old routine, the sign-in is not picked up automatically there. To rely on the browser login, he runs the script in a shell where the variable isn't set.